**Q: What stops Anthropic's canva-creator skill from making Canva designs I never asked for or agreed to?**

Three approval gates in this small-business plugin skill cover that. First, email rows get no Canva calls: the calendar's `Path` column, which separates `Canva (social)` rows from text-only email rows, is re-checked before every API call.

Second, the generation budget is always surfaced at pre-flight, so you see the total design count and approve it before Stage 1 begins. Third, the skill never skips Checkpoint 1, the calendar approval. Its stated reason is that generating before the calendar is approved is the largest source of wasted work in the skill.